**Q: I only found out weeks later that Claude had been downscaling some uploads and my boxes were off. Any guard against that?**

There is a per-image setting for it. By default, the Claude API resizes an image that exceeds the model's long-edge or visual-token limit without reporting it. Add this field to the image block in your request:

```json
"transformations": {"oversized_image": "error"}
```

With it set, an image that would be resized gets a 400 response instead, and the error names the size that fits. You can resize the file to that size, send it again, and use the returned pixel coordinates directly on the resized copy. What counts as oversized depends on the model: 2576 px and 4784 visual tokens on Claude 4.7 and later, 1568 px and 1568 visual tokens on all others.